The dispatch dashboard of a courier company, written in Go, shows agent replies from Claude Managed Agents (under `client.Beta`). On Go SDK v2, which targets Claude API version `2026-10-21`, the switch that picks out agent messages refers to a constant that no longer exists.

Version 2 removed the single-member enum types of required fields that can hold only one value. Those fields now use types from the `shared/constant` package. When reading a response, compare with the plain string:

```go
// Before
switch event.Type {
case string(anthropic.BetaManagedAgentsAgentMessageEventTypeAgentMessage):
}

// After
switch event.Type {
case "agent.message":
}
```

The dashboard also has a helper whose parameter was declared with the removed enum type. Any such variable, field, or parameter takes the field's new type, here `constant.AgentMessage`. To get the value of that type, call `constant.ValueOf[constant.AgentMessage]()`.